Noor maintains Claude Code rules for WSL users in `/etc/claude-code` and has never asked WSL to follow Windows policy. One day those rules stop applying on a developer's machine. She discovers that another team left a managed settings file under `C:\Program Files\ClaudeCode\` that can't be read.

On Claude Code v2.1.282 or later, this is defined behavior on WSL. Claude Code skips `/etc/claude-code` in two unreadable-policy cases: when a managed settings file exists under `C:\Program Files\ClaudeCode\` but can't be read, and when the HKLM registry value is too large to read.

The managed setting `wslInheritsWindowsSettings`, which turns the Windows policy chain on for WSL, doesn't change this, because the skip happens with the chain on or off. Setting it to `false` won't help Noor. She needs to resolve the unreadable Windows file and check the HKLM value's size.